# `MAX_TOOL_TURNS` in the Rust MCP client

`MAX_TOOL_TURNS` limits how many rounds the tool-use loop may run in the Rust client of the Model Context Protocol (MCP) "Build an MCP client" tutorial, docs version 2026-07-28. When the limit is reached, the text of Claude's last reply is kept. Any `tool_use` blocks in that reply, meaning requests for more tools, are not executed, and a note is added to the output.

```rust
if wants_tools {
    final_text.push(format!("[Stopped after {MAX_TOOL_TURNS} tool-use turns]"));
}
```

`wants_tools` becomes true when the last reply contains a `tool_use` block.